**Explicit approval before exchange accounts are created**

Before any queued exchange account is created in Tres Finance, the user has to approve the batch explicitly, with a reply like "go ahead", "confirm" or "yes". To obtain that approval, Claude lists all the queued accounts in plain text, each with its account name and exchange, and asks whether to proceed. In the TRES Finance plugin for Claude Code, this review is step EX-5 of the tres-wallets-upload skill.